**Writing a validator for EFS bucket names. What are the rules?**

*I want our form to reject bad names before we call the Admin API.*

These constraints apply to `bucket_name` in the `provider_config` that you send when registering an Amazon S3 bucket for customer-owned storage in Enterprise Frontier Safeguards (EFS, in beta):

- The length is 3 to 63 characters.
- Only lowercase letters, digits and hyphens are allowed, so dots are out.
- The first and last characters are each a letter or digit.
- The name is globally unique.

So `acme-claude-retention` fits the format, while `Acme-Retention` and `acme-retention-` don't. A pattern check can't cover one further rule: when the setup file from the Claude Console creates the bucket, pick a name that none of your existing buckets uses.